A remote session's `created_at` in the Claude Enterprise Compliance API can be earlier than a scheduled run that took place in it. The reason is that a run may continue an existing session rather than open a new one, and the timestamp marks the start of the session, not of the run. Ownership follows the task, so passing the task creator's ID in `user_ids[]` on the remote session list finds these sessions when a user created the task in Cowork. Both behaviors apply to cloud runs of Cowork scheduled tasks.